**A Windows SSH host has no Claude Code sandbox**

Connecting Claude Desktop (2.26454.0 or later) over SSH to a host that runs Windows, for example, leads to a session message saying that the organization's sandbox isn't running and that "Claude Code has no sandbox for that operating system". The cause is the operating system, so the remedy is a different machine, one that runs macOS or Linux. The organization's OpenTelemetry collector receives this case with the `reason` `unsupported`.